`partial` is not the label that Claude Code's `claude plugin eval` gives a suite whose runs hit a usage-limit or rate-limit error partway through. The suite still finishes and is not marked `partial`. The runs that ended with the error score 0 without grading, and the command exits non-zero. Before Claude Code v2.1.299, a run that ended on an API error was graded on what it had produced.